**Q: Can I combine top effort with thinking turned off? I tried `xhigh` and got a 400.**

Not on every model. Some Claude models cap the effort level (`output_config.effort`) whenever thinking is off, whether you turned it off using the `"disabled"` type or the `"between_tools"` type. On those models, both `xhigh` and `max` trigger a 400 `invalid_request_error` from the Claude API, like this one:

```text
output_config.effort 'xhigh' is not supported when thinking is disabled on this model. Use effort 'high' or below, or enable thinking.
```

So you have to choose. Leave thinking off and use `high` or lower, or get the higher levels by omitting the `thinking` field or sending `thinking: {"type": "adaptive"}`.